Offering zero data retention (ZDR) to a customer of your Claude-based product involves recording, on Anthropic's side, that this customer is eligible, and then identifying them on each request. Because that record applies solely to the customer whose eligibility was checked, it can't be shared with another. The record is a mark on the customer's user profile, set with the `platform-efs-attestation-2026-11-05` beta, and the identifier sent with each request is that profile's ID.